**Compiler rejects my request passed straight to `NewToolRunnerStreaming`**

*I wrote `client.Beta.Messages.NewToolRunnerStreaming(ctx, params)`, copying the shape of `NewStreaming`. It doesn't build. What did I get wrong?*

Both arguments. In the Claude API Go SDK, this beta constructor takes the tools first, as a `[]anthropic.BetaTool` slice, and an `anthropic.BetaToolRunnerParams` value second. Your request isn't passed bare: it goes inside that value's `BetaMessageNewParams` field. The same struct accepts `MaxIterations`, for example 5.

```go
runner := client.Beta.Messages.NewToolRunnerStreaming(
    tools, // []anthropic.BetaTool
    anthropic.BetaToolRunnerParams{BetaMessageNewParams: params, MaxIterations: 5},
)
```

The variable `params` has the type `BetaMessageNewParams`. The context is not one of the constructor's two arguments; you supply it afterwards, when you call `runner.AllStreaming(ctx)` to iterate.